Consecutive `thinking` blocks in one turn are verified as a group under the Claude API's preserved thinking. The grouping applies when no other block sits between them. A client that leaves out thinking must therefore omit the whole group or keep the whole group. If a turn opens with two thinking blocks and then a text block, sending back only the second thinking block breaks the rule. The `prefix_diff.py` script of the preserved-thinking migration workflow doesn't test this.